The `secret` field on a self-hosted Claude Managed Agents work item holds the credential for that item's session. An orchestrator that runs one container per session copies it into the container's `ANTHROPIC_WORK_SECRET` environment variable, where the worker uses it, including for memory stores. In Python, with `work` being an item yielded by the work poller:

```python
env = {"ANTHROPIC_WORK_SECRET": work.secret}
```

Two handling rules apply. The value goes only into the sandbox that serves that one session, and it must never be written to logs.